**Escalation log: the second revoke fails on a Claude Enterprise MCP tunnel**

A connect token for an MCP tunnel was pasted into a public ticket. No setup token, private key, host or Owner account was involved, so the team began with the leaked-token response, which applies when no compromise case does. The tunnel's page had a **Connect tokens** section and no beta markings.

**Revoke attempt one failed.** The incident remained a leaked token.

**Revoke attempt two failed.** Two failed revokes make the incident a compromise. Possible exposure of a setup token alongside the connect token would have had the same effect from the outset.

**Two people started at once.** The Primary Owner took the steps that name the Owner, which a regular Owner could equally have done. The engineer who runs the tunnel stack began saving logs and held every later command until the tunnel was archived.

**Archive.** The Primary Owner opened **Organization settings > Tunnels** at https://claude.ai/admin-settings/tunnels, chose **Archive** from the tunnel's three-dot menu, which closed its connections, and told the engineer. The action has no undo: the team would later add its connectors again, under new URLs.

**Tokens.** Archiving leaves tokens unrevoked. With **Status** set to **All** on the **Tunnels** page, the Primary Owner opened the archived tunnel and revoked the entries under **Setup tokens** and **Connect tokens** one by one. Any revoke that fails at this stage is reported to the engineer. Only a tunnel whose banner said "This is a beta tunnel" skips the step, and this tunnel had no such banner.